`/clear` starts over in Claude Code, and running it between unrelated tasks means the next task doesn't keep paying for the previous one's history. In the terminal the command also accepts a name:

```
/clear oauth-migration
```

The name applies to the session you're leaving, so you can find that session in `/resume` later.